**Warning the model one turn before the loop is halted**

Suppose application code will halt a Claude agent once it has made a set number of calls. If the halt arrives unannounced, the work done so far yields no reply. Telling the model, a turn ahead, that only one call remains gives it the chance to answer. This notice is the last-call message, and it accompanies a cap on calls per task. Some models treat harness text inside or straight after a tool result as possible prompt injection, so check the target model's migration guidance first.